A usage percentage with one decimal place can be read from the `get_usage` response in the Claude Agent SDK for TypeScript from release 0.3.335 on. Both the `model_scoped` rows and the rate-limit windows can carry it, but only in responses where the server supplies it. The name of this more exact figure is `utilization_precise`.